The setup wizard of a 3D-printing quote tool swallows error bodies and shows only "failed (400)" when someone registers an address for Anthropic's key alerts. Its author is now building a private list of validation rules to explain failures.

Showing the API's own message is simpler. Organization webhooks, a beta feature of the Claude API, reject invalid input with a `400` that explains itself. If the `url` breaks the endpoint field rules, or a create request lists no event types, the message says what's wrong. If `enabled_events` contains a type that organization webhook endpoints don't accept, the message lists the accepted types.

This Python SDK call supplies event types for the encryption key alerts:

```python
client = anthropic.Anthropic()

endpoint = client.beta.organization.webhooks.create(
    url="https://example.com/anthropic-webhooks",
    name="Key alerts",
    enabled_events=["external_key.failed", "external_key.recovered"],
)
```

The no-event-types error concerns create requests. In an update, an empty `enabled_events` list leaves the existing event types unchanged.